While building a video-editing copilot, a developer writes a home-made lookup function that picks the right editing commands for Claude from a long list. To format its answer, she starts copying the `tool_search_tool_result` block she saw in a response from Anthropic's built-in search.

That block is the wrong model. On the Claude API, `tool_search_tool_result` is the server-side format of the built-in tool search tool. A custom client-side search always replies with a standard `tool_result` whose content array holds `tool_reference` blocks, each pointing to a discovered tool by name:

```json
{
  "type": "tool_result",
  "tool_use_id": "toolu_your_tool_id",
  "content": [{ "type": "tool_reference", "tool_name": "discovered_tool_name" }]
}
```

Here `tool_use_id` identifies Claude's call to her lookup function. The API turns each reference into the full tool definition for Claude, using the matching definition that she supplies in the top-level `tools` parameter.